**Q: First production agent on Claude Managed Agents. Is there a sensible baseline for tool permissions that I can copy?**

Yes, and it has three parts. First, give the prebuilt toolset the `auto` policy through its `default_config`, so the server runs calls it judges safe, denies high-risk ones and pauses any it cannot judge:

```yaml
type: agent_toolset_20260401
default_config: {permission_policy: {type: auto}}
configs: [{name: web_fetch, enabled: false}, {name: web_search, enabled: false}]
```

Second, pick out any tool whose calls a person must review before they run, and put `always_ask` on that tool. Third, don't change `mcp_toolset`, the toolset for MCP servers that connect the agent to services such as GitHub or Linear. Its default is already `always_ask`, and the recommended setup keeps it there.